**The "Mobile app restriction" setting**

"Mobile app restriction" is a Claude organization setting with three options. "No restriction" blocks neither Claude for Intune nor Claude's other mobile apps. "Block unmanaged apps" blocks apps such as Claude for iOS and Claude for Android but does not block Claude for Intune. "Block all mobile apps" blocks those apps and Claude for Intune as well. Anthropic's Compliance API reports changes through two update types: `managed_mobile_apps_enabled` for Claude for Intune and `public_mobile_apps_enabled` for the other mobile apps.